Work that once needed engineering intervention can now be handled by support staff at Gumroad, which lightens the engineering team's load. The mechanism, as CEO Sahil Lavingia described it in Anthropic's customer case study, is that the customer support team uses Claude to triage incoming issues and often to fix them itself. Gumroad had chosen Claude 3.5 Sonnet for coding tasks.